`client.beta().environments().create(...)` accepts an `EnvironmentCreateParams` object and returns a new Claude Managed Agents (beta) environment. In the Anthropic Java SDK, the builder for that object receives a label through `.name(...)` and a `BetaCloudConfigParams` object through `.config(...)`.

```java
var environment = client.beta().environments().create(EnvironmentCreateParams.builder()
    .name("my-dev-env")
    .config(BetaCloudConfigParams.builder()
        .networking(BetaLimitedNetworkParams.builder()
            .allowPackageManagers(true)
            .allowMcpServers(true)
            .build())
        .build())
    .build());
```

This in-code route suits programmatic provisioning; version-controlled files synced with `ant apply` are the recommended approach.